**Q: I've linked a few tools to my personal claude.ai account. If a teammate tags Claude in our Slack channel, can it dig into my stuff to answer them?**

It can't. The tools on your own claude.ai account are called connectors, and Claude Tag (Claude working in your team's Slack) never uses them for anyone else's request. It can offer to use your connectors for a task that you asked for in a channel or group DM, and it does so only after you allow it. Apart from that case, your connectors don't do the channel's shared work.

The boundary runs the other way too. A channel's connections, meaning Claude Tag's own sign-ins set up on the Claude Tag admin page, don't follow you or anyone else into a DM.